**One tool round per message, then text or an exception**

Chained tool calls are outside what Anthropic's Python customer support chatbot covers: each user input gets at most one tool round. After that round, or straight away when Claude used no tool, the code needs words to show. It scans the response content for the earliest block where `type == "text"`, records its `.text` under the `"assistant"` role and hands it back. A first response or follow-up response lacking such a block ends this way inside `process_user_input`:

```python
raise Exception("An error occurred: Unexpected response type")
```